**Checking an external key config against the customer's KMS**

Checking an external key config against the customer's KMS, or key management service, has its own endpoint in the Claude API. The caller sends **POST** `/v1/organizations/external_keys/{external_key_id}/validate`, filling in the ID of the config to check. Without the `/validate` suffix, a POST to that path would update the config. The checking operation goes by the name Validate External Key.